Rafael inherited a research assistant at a market analysis firm. Claude has tools for searching past reports and querying spreadsheets, and it decides how to use them. He tries to write tests and add monitoring, but he cannot say beforehand which tools a given question will trigger or in what order.

This difficulty comes with the architecture. The assistant is an agent, meaning Claude is given basic tools and formulates its own plan. Agents are more challenging to instrument, test and evaluate than workflows because the developer often doesn't know what series of steps the agent will execute. A workflow, a predefined series of calls to Claude, is far easier to test since each exact step is known. Rafael moves the weekly summary, whose steps he can list, into a workflow and keeps the agent for unpredictable questions.